**Tempted to tear down the Azure setup and redo it cleanly, since the subscription verified but never linked. Any reason not to?**

Leave it in place. Anthropic's Verification Portal can verify an Azure subscription without linking it, and in that case access was verified, so the setup in Azure should stay as it is.

Your next step depends on who uses Claude. If your own customers use Claude through your product, contact your account team and don't link again. If they don't, act on the specific message that the portal showed: "No Claude usage found in Microsoft Foundry for this subscription", "Claude usage in this subscription is already linked somewhere else", or "This subscription couldn't be linked". Each has its own remedy.